# From raw data to report: a stage-by-stage view of tres-asset-balance-validation

Once TRES Finance and DeBank data are in hand, the `tres-asset-balance-validation` skill in the TRES Finance plugin for Claude Code moves through these stages, among others.

**Aligning chains.** Each token in DeBank's `all_token_list` response carries a `chain` field, whereas a TRES balance belongs to a platform given by the wallet's `platforms` array or the balance's context. Matching of regular assets must respect the chain, and the skill tries a per-chain match before any cross-chain aggregation. Its mapping reads `eth` as ETHEREUM, `arb` as ARBITRUM, `op` as OPTIMISM, `matic` as POLYGON, `base` as BASE, `bsc` as BNB (Binance) and `avax` as AVALANCHE. It continues with `ftm` for FANTOM, `xdai` for GNOSIS, `era` for ZKSYNC, `celo` for CELO, `linea` for LINEA, `scrl` for SCROLL and `mnt` for MOONBEAM.

**Totalling position tokens.** TRES DeFi positions come from the `getStatelessWalletsPositions` query, where each position lists its tokens as `children`. The skill groups these by symbol and adds up the amounts, converting any string amount with `float()`. Summing is needed because a position can repeat a token, as with supply plus unclaimed rewards in QuickSwap or Uniswap V4. The `displayName` field reveals the protocol and the token composition.

**Rendering the results.** The final stage produces two files in the outputs directory. One is an interactive, dark-themed HTML report with filter buttons, wallet cards that collapse and a DeFi Positions section dedicated to each wallet. The other is a PDF generated with reportlab in landscape A4, where all wallet tables appear expanded.